A crossword publisher's clue-writing tool has three sliders that editors use to make suggestions tamer or wilder. They set `temperature`, `top_p` and `top_k` on each call to the Claude Messages API. The developer is preparing a move to API version `2026-10-21` and hopes that picking a different Claude model will keep the sliders alive.

No model choice helps. From API version `2026-10-21` onward, a request containing any one of those three parameters returns a 400 error on every model. The fix is to omit them and steer Claude by prompting, so the sliders can become presets that change the wording of the request. In Python:

```python
import anthropic

message = anthropic.Anthropic().messages.create(
    model="claude-opus-5-6",
    max_tokens=1024,
    messages=[{"role": "user", "content": "Write five very different, playful clues for OTTER."}],
)
```

Staying on an earlier version is not a full escape, because there Claude 4.7 and later models and Claude Mythos Preview can also return a 400 error.